File checks, a beta part of Inference hooks for Claude Enterprise organizations, send the organization's AI security server a message called a file frame for each covered upload and wait for an allow or deny verdict. The server can base that verdict purely on the file's Microsoft Purview sensitivity labels (MIP labels), without receiving the file. As long as **Send file content** stays at its default, off, the file frame carries neither bytes nor text from the upload. The guarantee covers file frames alone: prompt frames, which are a separate check, can still hold text taken from the file.